**How to install Anthropic's On-Call Kit**

The On-Call Kit (GitHub repository anthropics/oncall-kit) puts Claude in a team's Slack incident channel to investigate alerts. These four steps take a team from an untouched repository to a running setup.

1. **Check your stack before asking anyone for anything.** Verify that a read-only connection exists for each capability you will bind: metrics (Grafana, Datadog or similar), logs, code host, pager and alert channels. A missing one is acceptable, because the kit works around each gap and the Gaps section of the generated `STACK.md` records exactly what you lose. Find out what is missing before the admin conversation.

2. **Copy the kit into the repository that your on-call channel will read**, usually the team or infra repo. Merge the whole rules block of `CLAUDE.md` verbatim into your own `CLAUDE.md`. Then copy `skills/` (oncall-setup, triage, handoff and optionally weather), `templates/`, `eval/replay.md`, `ONBOARD.md` and `README.md`, which the oncall-setup skill reads by name. Two folders are optional: `test-fixtures/` (the demo and regression test) and `hooks/` (plugin installs only).

3. **Connect the channel.** The kit uses Claude Tag, which makes @Claude a member of Slack channels and is available on Claude Team and Enterprise plans. In the incident channel, run:

   ```
   /invite @Claude
   ```

   An Owner then attaches the read-only connections from step 1. `TAG-SETUP.md` explains what you can do yourself and what needs your Claude org Owner, and it includes a paste-ready request message with a suggested pilot spend limit.

4. **Run setup.** Say this in the channel, or type the same in a Claude Code session opened in the repo:

   ```
   @Claude run the oncall-setup skill
   ```

   Each phase stops and waits for your sign-off before the next begins, and nothing activates until the final phase.